If the OpenTelemetry spans that the Claude API exports show token counts, timing, status and identifiers but no prompts, completions, or tool inputs and outputs, that matches the default behavior of a telemetry destination. A new destination works this way unless you pick another mode. An existing one returns to it when an update passes `null`, as shown below. The mode is `"metadata_only"`, a value of `traces.content_mode`.

```json
{ "traces": { "content_mode": null } }
```